**`/rewind` and permission modes**

`/rewind` was changed in Claude Code 2.1.354, released December 21, 2026, to keep the current permission mode when you pick a prompt from before a resume or before a `/branch`. The change has one exception: if the prompt you pick is a plan mode prompt, plan mode still turns on.